A photo studio's asset manager uses Claude Fable 5.2 to organize shoots. Its system prompt says "never delete files", which the developer meant as a guard against surprise deletions. The studio still wants the agent to handle clearing duplicate exports once someone agrees.

That wording rules the job out, because Claude Fable 5.2 treats an instruction containing "never" as absolute. Any exception has to be written explicitly. When the model should keep responsibility over an action, the rule should name the condition for it:

```text
ask for approval before deleting files
```

This line replaces "never delete files" and leaves deletion within the agent's job, subject to approval. The developer applies the system prompt change to new conversations only, and keeps the application's own confirmation step for risky or irreversible actions.